# What the law asks and what the takedown skill collects

The takedown skill in the ip-legal plugin of Anthropic's claude-for-legal repository pairs legal requirements for a DMCA notice with concrete steps in its send mode. The table sets out three pairings, as the skill states them.

| Authority | Requirement | What send mode does |
|---|---|---|
| §512(c)(3) | "information reasonably sufficient to permit the service provider to locate the material" | Step 2 gathers the platform, specific permalinks, an account of how the material infringes (verbatim copy, substantially similar or derivative) and evidence showing timestamp and URL. |
| *Lenz v. Universal Music Corp.*, 801 F.3d 1126 (9th Cir. 2015) | The copyright holder must consider fair use before sending. | Step 3 runs a fair-use gate. |
| §512(c)(3)(A)(v) | "a statement that the complaining party has a good faith belief that use of the material in the manner complained of is not authorized by the copyright owner, its agent, or the law" | Step 4 checks the basis for that belief. |

The location requirement is comparatively light. URLs alone usually satisfy it in the skill's view, though they have to be precise, and a single notice may list several of them when one service hosts them all.

The *Lenz* duty concerns process more than outcome. It applies even where the sender ends up concluding "not fair use," and the skill treats it as a consideration step that the sender must be able to prove, not as a judgment on fair use.

One item is absent from the requirements for sending: US copyright registration. The skill says that a takedown can go out without it. Filing suit on a US work does require registration, and whether it preceded the infringement controls statutory damages and fees.